**Q: I keep my `~/.claude/skills/` directory tidy. Am I right that cwc-makers doesn't rely on symlinks in there?**

You're right. The skill content of the cwc-makers plugin for Claude Code is vendored from the upstream `moremas/build-with-claude` repository, meaning that a copy is included in the plugin itself. The purpose is to give Claude the domain knowledge in context without symlinking anything into `~/.claude/skills/`.

Inside the plugin, the skills sit at `skills/m5-onboard/`, the provisioning playbook for the M5Stack Cardputer-Adv, and `skills/cardputer-buddy/`, for iterating on apps after onboarding. `/maker-setup` still clones the upstream repository as the first step of onboarding.